**Reading a web tool configuration field by field (Claude Managed Agents)**

In Claude Managed Agents, the prebuilt toolset `agent_toolset_20260401` takes per-tool settings through its `configs` array. This toolset entry sets up both web tools:

```json
{
  "type": "agent_toolset_20260401",
  "default_config": { "permission_policy": { "type": "auto" } },
  "configs": [
    {
      "type": "web_search",
      "name": "web_search",
      "enabled": true,
      "allowed_domains": ["docs.example.com", "arxiv.org"],
      "user_location": { "type": "approximate", "country": "US", "timezone": "America/Los_Angeles" }
    },
    {
      "type": "web_fetch",
      "name": "web_fetch",
      "enabled": true,
      "blocked_domains": ["ads.example.com"],
      "max_content_tokens": 50000
    }
  ]
}
```

**`default_config`** sets `auto` as the toolset's permission policy. The two objects in `configs` then carry settings specific to one tool each.

**`allowed_domains`** on the search entry is an exclusive list: `docs.example.com` and `arxiv.org` are the only listed hosts search can draw from. **`blocked_domains`** on the fetch entry works the other way, naming a host that fetch cannot reach. Using both field names in one toolset is valid here because they sit on separate entries. On the same entry they are mutually exclusive. The lists are also independent, so the search allow-list does not narrow what fetch can read.

**`user_location`** belongs to `web_search`. Its `type` is `"approximate"`, and it accepts four optional fields: `city`, `region`, `country` and `timezone`. One or more of them must be present. `country` is a two-letter uppercase ISO 3166-1 code such as `US`, and `timezone` is an IANA name such as `America/Los_Angeles`.

**`max_content_tokens`** belongs to `web_fetch` and must be a positive integer. The value 50000 caps how much fetched text enters the agent's context. The cap covers text only, so binary content such as a PDF is not limited by it.